`deadlines.yaml` and `client-comms/[case-id]/log.md` are the two files that supply specific parts of a handoff memo, the end-of-semester document written for each active case in the legal-clinic plugin of Anthropic's claude-for-legal GitHub repository. The memo's pending deadlines are pulled from the first file, and its communications history is pulled from the second.

```
deadlines.yaml
client-comms/[case-id]/log.md
```